At her desktop computer, a freelance illustrator has found a drawing tablet that is already marked down. Before ordering, she wants to know whether anything more can be earned on the purchase, and which store would give the most back.

Paybooc, a plugin in the Claude marketplace, addresses this. According to its listing, it suggests three things on top of any discounts shown. The first is Paybooc Shopping Rewards links to partner online stores. The second is each store's reward rate, which lets her compare the stores. The third is a QR code for PC.

The listing says that only this tool can create the rewards links, so she needs Paybooc added to Claude in order to get one. She names the tablet and reads the rates. Whether her order is eligible, and how the reward is paid out, follows partner terms.